Timing affects whether a trial participant can take back permission to keep their biological specimens for future research. While the study is running the participant may withdraw that consent, but once the study is completed it may no longer be possible. That wording is the customizable example under Future Use of Stored Specimens and Data, Section 10.1.4 of FDA-Clinical-Protocol-Template.md, found in the clinical-trial-protocol skill of Anthropic's anthropics/healthcare GitHub repository.